Every Monday, a scheduled job at a veterinary clinic's booking service checks which Claude models are available, using Anthropic's `ant` command-line tool. After the machine moved to `ant` v2.0.0, the job stopped with `flag provided but not defined`.

The job passes its key as a flag value. Version 2.0.0 removes both `--api-key` and `--auth-token`, because a value typed on the command line is visible in shell history and process listings. Both flags had printed a deprecation warning since v1.27.0. A command that still includes one now halts instead of running.

Moving the key into an environment variable fixes the job:

```bash
# Before: stops in v2.0.0
ant --api-key "$KEY" models list

# After
export ANTHROPIC_API_KEY="$KEY"
ant models list
```

A job that passed `--auth-token` would set `ANTHROPIC_AUTH_TOKEN` in the same way.